**Weak monotonicity on the effort axis**

Weak monotonicity describes how quality responds to a Claude model's effort setting: turning effort up does not reliably raise the score. In one measured model family, the high notch came in below the low notch on single-run screens. That result was a tie within the measured noise band of about ±6, and the high notch consumed 1.7× the tokens. For this reason the staircase walk, which searches model tiers and effort notches for the cheapest acceptable cell, never leans on quality rising with effort.